# Design note: choosing tools for an MCP server that wraps an existing API

An MCP (Model Context Protocol) server gives Claude tools it can call. When the server sits in front of an existing API, the tools should follow the tasks people bring to Claude, not the API's list of endpoints. Each tool then calls as many endpoints as its task requires.

Consider a fictional meeting room API with four endpoints. A request like "Find a room for six people at 10 a.m." needs both the room list and the day's bookings, so an endpoint-per-tool design costs Claude two calls for one task. Grouping by task gives two tools:

| Tool | Endpoints it calls |
|---|---|
| `find_available_rooms` | `GET /rooms`, `GET /bookings?day=` |
| `book_room` | `POST /bookings` |

`DELETE /bookings/{id}` gets no tool, since neither finding nor booking uses it.

**Why not merge the two?** In chat, Claude in Manual mode asks for confirmation before using a tool. With separate tools, a person can always allow the search and still approve each booking. A combined tool would turn permission to search into permission to book.

**Labeling each tool.** Annotations on every tool state whether it changes data, and Claude uses them to decide when to ask. In version 2 of the MCP Python SDK, the search tool is declared with `ToolAnnotations(read_only_hint=True)` and the booking tool with `ToolAnnotations(read_only_hint=False, destructive_hint=False)`, meaning it changes data but only by adding.

**Trimming results.** Whatever a tool returns lands in Claude's context. The `GET /rooms` endpoint includes each room's floor and cost center, which the search task doesn't need, so the tool drops them:

```json
{"available_rooms": [{"id": 3, "name": "Room 215", "seats": 12}]}
```